**A last-minute fix after the checks passed**

Jun ran the checks on his Claude plugin for chess study plans, saw no blockers, then noticed a typo in the README and pushed a quick correction. He figures the earlier result still holds.

It doesn't. In the developer portal for Anthropic's directory at claude.ai/directory/manage, selecting **Validate** on the **Source** step runs the directory's validation checks on the plugin, and the result applies to one commit. Any push to the branch after validating means validating again before continuing, so Jun selects **Validate** once more. The same loop applies when a finding blocks submission: fix it in the repository, push the fix, and validate again. The plugin pre-submission checklist explains what each kind of finding means.